**Comparison: four commands that work with policy and positions in `ai-governance-legal`**

Several commands in the AI Governance Plugin (`ai-governance-legal`), part of Anthropic's claude-for-legal GitHub repository, involve a team's AI policy or governance positions. They differ in what they examine and what they return.

| Command | What it examines | What it does |
|---|---|---|
| `/ai-governance-legal:vendor-ai-review [vendor/file]` | A vendor AI agreement | Reviews it against the team's governance positions |
| `/ai-governance-legal:reg-gap-analysis [regulation]` | A new regulation or guidance | Diffs it against current policy and practice and produces a remediation plan |
| `/ai-governance-legal:policy-monitor` | Outputs, or a proposed new practice | Looks for practice drift and drafts AI policy language updates |
| `/ai-governance-legal:policy-starter` | Published model policies | Produces a first-draft firm AI usage policy |

Gap analysis and policy monitoring address different directions of change. The first handles incoming regulations, while the second handles internal practice drift, meaning a gap between the AI policy and actual practice. Policy monitor runs either as a weekly sweep or as a direct query about a proposed new practice. The sweep needs an outputs folder configured during setup, and direct-query mode works without one.

Policy starter draws on the ABA, state bars, ILTA, CLOC, NIST, the EU AI Act and peer policies. What it produces is a draft for attorney review and not a finished policy.

That draft is adapted to the practice profile, the file that the cold-start-interview skill writes from an interview and seed documents. The profile is stored at `~/.claude/plugins/config/claude-for-legal/ai-governance-legal/CLAUDE.md` and survives plugin updates.